Ben leads an engineering team whose Claude Code settings switch workflows off. He assumes that also rules out automated reviews of pull requests, so the team has been reviewing everything by hand and not trying the review command.

Reviews can run under that setting. On September 29, 2026, Claude Code 2.1.285 changed Code Review's pull request reviews and the `/ultrareview` command to run even when `disableWorkflows` is on.

There is one exception. If the machine running the review has `disableWorkflows` set by its own administrator, through MDM (device management) or the managed-settings file, the review does not get this exemption. Ben should therefore find out where the setting comes from. When it was not placed on the reviewing machine by that machine's administrator through either of those routes, his team can use Code Review and `/ultrareview` while leaving `disableWorkflows` on.